**What happens to a version string when an MCP server is published**

Two outcomes are possible once a Model Context Protocol (MCP) server's version string reaches the MCP Registry, which is still a preview service. If the string parses as a semantic version, such as `1.0.0`, it is sorted and flagged as the newest only when that is appropriate. If parsing fails, as with the non-semantic date `2025-06-18`, the flag is set every time. The name of this flag is "latest".